**What happens between the request and the answer**

Elias is onboarding his finance team to Claude in Slack. A colleague asks what goes on after she sends a request, and whether it differs by channel.

It does not. Every Claude Tag session, in any channel, follows one five-step loop:

1. The session starts when someone tags `@Claude` with a task that needs a working session, or when a scheduled routine runs.
2. A sandbox builds. This is an isolated working environment, one per thread.
3. The working loop runs. Claude works with the channel's access and edits its checklist in place.
4. The result lands in the thread as an answer, a doc, a chart, or a pull request.
5. A quiet period follows, in which the sandbox is released and the thread persists.

A new reply rebuilds the sandbox and starts the loop again.